**I've added several plugin catalogs to Claude Code over the months and honestly lost track. Is there one place to see them all and where each came from?**

Yes. Claude Code calls those catalogs marketplaces, and the `/plugin` panel has a tab for them. Run `/plugin` in a session and go to the **Marketplaces** tab, which shows every marketplace you've registered together with its source. Select any entry and you can browse the plugins it offers, update its listing, switch auto-update on or off, or remove it. Be careful with that last action, because removing a marketplace can uninstall the plugins you installed from it.